# Worked example: running a Claude Science job on a lab cluster from Cowork

Priya studies proteins at a company on a Team plan that keeps **Chat and Cowork unified** off. An Owner set up Claude Science, Claude's beta tools for scientific research, in Cowork only.

**Picking a place to run.** In Cowork only, Priya uses the Claude desktop app on her Mac (Windows is the other supported platform). Code can run on her computer, though without its GPU, or on a server or cluster over SSH. Had the company turned the unified setting on, she could work from web, desktop, or mobile, with code running in the cloud, on her computer, or on a server or cluster. Her job is large, so she chooses the lab cluster.

**Connecting.** SSH, research sites, the Reviewer, and interactive viewers work the same in her organization as in one with zero data retention for Claude Code, so she follows that procedure:

1. She opens **Science** in the desktop app's sidebar.
2. Under **Remote compute**, she selects **Add compute**.
3. She adds the cluster as a machine to connect over SSH. An existing machine could be picked instead.
4. She selects **Start new task** and sends her message.

**Checking results.** The Reviewer has Claude check its own work, and in Cowork it requires a new task in desktop app version 19.56994.0 or later. Priya's app met that version when she started the task. Once Claude has used Claude Science, she selects **Review** in the task's side panel. She runs it by hand because auto-review doesn't run in Cowork, then explores the protein in an interactive viewer, which does work there.